An engineer on a log-cleanup utility plans to define three custom tools for Claude: one to write a script, one to edit it, and one to run it. For work that can happen in a sandbox, the code execution tool in the Claude API already covers all three.

Adding the tool automatically gives Claude two capabilities. Bash commands let it run shell commands for system operations. File operations let it create, view, and edit files directly, and that includes writing code. One entry in the `tools` array enables both:

```python
tools=[{"type": "code_execution_20250825", "name": "code_execution"}]
```

Claude can mix the two freely within a single request. For the log utility, that could mean creating a parsing script, running it from the shell, viewing the output file, editing the script, and running it again, all inside the tool's sandboxed container.